# Which Users page control fits the job in Claude for Government?

The **Users** page in the Claude for Government organization admin portal lists all members of the organization, each on a card where owners manage the person's role, seat tier and usage limits. A seat tier is the assignment that controls model access and usage. The goal determines which control to use.

**To find the right person,** open **Filters**. It narrows the list to a role or a seat tier, and it can include deactivated accounts.

**To stop someone from using models while keeping their account,** set the **Seat tier** dropdown to **Unassigned**. Model access ends, while the account and any admin access stay. An Owner can't do this to a Primary Owner, whose seat tier Owners are not allowed to change. If the directory provisions the user, provisioning can overwrite the choice.

**To end someone's open sessions,** select **Sign out everywhere** in the card's **…** menu. It closes all of the person's sessions, both in the browser and in Claude apps on every device they use. It does not lock them out, because they can sign in again unless the account is deactivated.

**To let someone who hit a spend limit continue right away,** select **Reset usage limits** in the same menu. The reset clears their consumption against both the 5-hour and 7-day limits, and the Analytics page keeps showing that usage. The action is unavailable for users on Anthropic-managed tiers. It is also missing from the menu whenever **Let organizations manage their own seat tiers** is off, and a tenant administrator can change that setting.